The founder and former CTO of MongoDB, Eliot Horowitz, who is also the CEO of Viam, started a company in January 2025 with Nicole Maffeo to tackle the difficulties of home cooking. Maffeo brought a background spanning finance, computer vision and ML infrastructure at Google AI research. The company the two co-founded is Gambit Robotics, which Anthropic profiled in a case study for its use of Claude in a real-time cooking device.